**The `events` parameter takes a list, so fewer HTTP calls seems like a free win when many workflow agents want tool results. Catch?**

The catch is all-or-nothing handling. Claude Managed Agents (beta) refuses an entire request when it refuses any one event in it. A tool result for a workflow run's thread that the server has already archived can return 400, and it would take the other events in that request down with it. Send one result per request. This Python loop does so, with `finished` holding pairs of a tool call event and its output text:

```python
for event, text in finished:
    try:
        client.beta.sessions.events.send(
            session_id,
            events=[{
                "type": "user.custom_tool_result",
                "custom_tool_use_id": event.id,
                "content": [{"type": "text", "text": text}],
            }],
        )
    except anthropic.BadRequestError as error:
        print(f"Answer to {event.name} refused: {error.message}")
```

After a 400, drop the result if its thread is `terminated`.